**Giving Claude access to research databases**

A researcher who wants Claude to consult research databases alongside uploaded gene expression files has two routes: choose from the tools that trusted partners have built for Model Context Protocol, or add a custom one. Availability is not uniform, since certain tools of this kind can be used only through Claude for Desktop. The feature that provides this database access is called connectors, and using it is an optional step in a genomic analysis.